**Streaming works nicely for my users, but I also need to save Claude's whole reply to my database. Do I have to glue the chunks together myself?**

No, the Claude Python SDK assembles the message for you. Call `stream.get_final_message()` inside the `with client.messages.stream(...)` block, after the loop over `stream.text_stream` has finished:

```python
with client.messages.stream(
    model=model,
    max_tokens=1000,
    messages=messages
) as stream:
    for text in stream.text_stream:
        # Send each chunk to your client
        pass

    # Get the complete message for database storage
    final_message = stream.get_final_message()
```

Your users still watch the text arrive in real time, and `final_message` holds the complete message object for database storage, further processing or other application logic.